An inventory analyst notices that Claude sometimes reports one more box on a pallet than the photo shows. She assumes that picture problems need picture fixes and is about to start editing her images.

The wording of the prompt is another thing she can change. According to the Claude Cookbook notebook "Best practices for using vision with Claude" (May 8, 2024, with code set to `claude-opus-5-5`), hallucination issues on images can be fixed with traditional prompt engineering techniques such as role assignment, which means telling Claude what kind of expert it is. With the Anthropic Python SDK, she can place the role in the text block that follows her image:

```python
{
    "type": "text",
    "text": "You have perfect vision and pay great attention to detail which makes you an expert at counting objects in images. How many boxes are in this picture?",
}
```

The notebook's own example pairs this role with a request to think step by step before answering.